At a bicycle manufacturer, a repair-help bot puts the customer's question first and appends the service manual after it. Nearly all of each Claude API request is the same material, but little is being reused.

Prompt caching works on prefixes, so it performs best when cached content opens the prompt. Good candidates are stable and reusable: system instructions, background information, large contexts like the manual, and frequently used tool definitions. The developer should move these to the beginning, mark the end of the unchanging part with `cache_control`, and let the customer's question follow.

The setup also needs regular review. Analyzing cache hit rates means watching `cache_read_input_tokens` (tokens retrieved from the cache) and `cache_creation_input_tokens` (tokens written to it) in the response `usage`, then adjusting the strategy as needed.